**Q: If Claude ignores one of my rules when writing technical articles, I just add another "DO NOT" line. Enough of those and it has to comply, right?**

A longer list does not guarantee compliance. Article prompts often grow this way: the output isn't quite right, so another prohibition gets added, until the prompt is a long list of "DO NOT" instructions. However many constraints the prompt contains, Claude may still sometimes use emojis, mention that it is an AI, or keep an unprofessional tone.

Chaining, which splits the work across sequential requests, addresses this problem. Send the original prompt with its constraints and accept an imperfect article, then send a second request asking Claude to revise it with specific, focused instructions.